The Spend Limits API is a management tool for Claude Enterprise members' limits, not a reporting tool. It does show spend, but the figure given for each member is period-to-date spend, meaning the amount accrued so far in the current limit period. Reports on usage and cost, whether broken down per user or into time buckets, are the job of the Analytics APIs or the Usage and Cost Analytics API.